**`canonical_model` in Claude Code OpenTelemetry**

`canonical_model` names a model the same way on every provider. Claude Code 2.1.345 (December 10, 2026) added it to OpenTelemetry output. Three other items came with it in that release: the cost of each request, the context window size of each request, and an event for plugins that don't load.